**Q: I keep scrolling past ActiveCampaign in the Claude marketplace and have never used it. What kind of product does it say it is?**

The ActiveCampaign connector's listing in the Claude marketplace calls ActiveCampaign "the AI marketing platform for growing businesses." That phrase is the listing's own description of the product. It appears in a sentence inviting you to connect ActiveCampaign "to organize contacts, add tags, and put your customer data to work." The rest of the listing stays on marketing and sales tasks: email campaigns, automations, contacts, deals, and reporting, handled from Claude once the connector has been added.